Recording, AI processing, custom effects and access to individual frames separate the two ways of rendering Zoom Video SDK video on Windows. In the comparison drawn up by the partner-built Zoom plugin in Anthropic's knowledge-work-plugins repository, an app that lets the SDK draw through the Canvas API gets none of these four capabilities. An app that wants all four, with frames delivered as YUV420, finds them on the self-rendered path called the Raw Data Pipe.